**Auto-connect with your identity provider** (`oauth.enterpriseManaged`) can be turned off again for a managed MCP server. In Claude Desktop 20.24353.0 or later, the switch moves a user who had signed in with a click to the account that the identity provider names. Once an administrator turns it off, that user goes back to their own account when the access token expires or the app restarts.